Partway through building a cost-labeling job for an event ticketing company, a developer realized that the job needs each claude.ai project's ID and decided to pull those IDs from the Analytics API. The key request, not yet sent, listed only the two tagging scopes.

The job sets project tags, the beta Claude Enterprise labels such as `cost_code` set to `CC-4410`. The project tag endpoints don't list projects, so the IDs have to come from elsewhere. When they come from the Analytics API, the Enterprise Admin API key also needs the `read:analytics` scope.

The request to the primary owner should therefore name three scopes: `read:project_tags` for `GET` requests, `write:project_tags` for `POST` requests, and `read:analytics` for finding project IDs. All of them must be included when the key is created, because an Admin API key can't gain a scope later.